A `claude -p` run (Claude Code's non-interactive mode) can end with code 0 while a subagent's slow command is unfinished, which happens when the command hits its timeout and moves to the background. The fix is a default timeout longer than the command takes. If the command belongs to a background subagent and runs more than 10 minutes, the background-work cap in `CLAUDE_CODE_PRINT_BG_WAIT_CEILING_MS` has to go up too. The timeout itself is set with `BASH_DEFAULT_TIMEOUT_MS`, as in `BASH_DEFAULT_TIMEOUT_MS=300000 claude -p "<prompt>"` for five minutes.